**Deciding how much freedom Claude has over tool calls**

A developer using the Claude Messages API can leave tool calls up to Claude, require a call to some tool, require one particular tool, or rule out calls entirely. Those four goals map to the types `auto`, `any`, `tool` and `none`. All four are set through one request parameter, `tool_choice`, written `ToolChoice` in Go and C# and `toolChoice` in PHP and Java.

The two requiring types are called forced tool use. Claude Opus 5 accepts them. Claude Opus 5.5 and 5.6, Sonnet 5.5 and 5.6, Fable 5.1 and 5.2, and Mythos 5.1 and 5.2 reject them with a 400 error.